`bridge.claudeusercontent.com` is the host through which several Claude features connect: Claude in Chrome, Cowork, Remote Tools, and work across apps in the Office add-ins. It matters for the Claude Enterprise IP allowlist (beta). If the organization's proxy sends this host out through a different address from the one used for `claude.ai` and `api.anthropic.com`, that address needs to be listed too.